Midway through drafting an opposition brief, a senior associate needs authority for a narrow holding, and CourtListener returns very little. What choices will she be given?

Anthropic's brief-section-drafter skill (claude-for-legal repository, litigation-legal plugin) scripts Claude's reply for thin research results. Claude says, "The search returned [N] results from [tool]. Coverage appears thin for [issue / holding]," and then offers four options:

1. Broaden the search query.
2. Try a different research tool.
3. Search the web, with results tagged `[web search — verify]` that should be checked against a primary source before anyone relies on them.
4. Leave the `[CITE NEEDED]` marker, which flags a cite not yet pinned, and stop.

The message ends with "Which would you like?" The skill puts the question to the user because accepting lower-confidence material is a partner's decision.